**Q: Oops, I mistyped an address when inviting someone to our Claude organization. How do I track that invite down and get rid of it with the Python SDK?**

List the invites through the Admin API, find the one with the wrong address, and delete it by ID. `client.organization.invites.list()` returns pending, accepted, and expired invites together, so printing `status` next to `email` helps you pick the right entry.

```python
client = anthropic.Anthropic()

invites = client.organization.invites.list(limit=10)

for invite in invites:
    print(f"{invite.id}: {invite.email} ({invite.status})")

deleted_invite = client.organization.invites.delete("invite_015gWxHNr6h6TdRPZTmuCGnn")

print(f"id: {deleted_invite.id}")
```

Replace the sample ID with your own, because `delete` takes the invite's ID and not the email address. The loop pulls in additional pages as needed, which means `limit=10` sets only the page size.